Consider four services that a team wants Claude to reach from Slack through a Claude Tag Bundle. The first needs no credential, so the team simply allows its host. The second is GitHub, so the team adds repositories to the Bundle. The third uses an OAuth sign-in (a client secret would lead to the same answer), so the team adds a connector to the Bundle in claude.ai. The fourth accepts an API key, and like any service that takes a key, password or private key, it calls for a Bundle credential, which the Claude Tag API (beta, Claude Enterprise only) can add.